# Comparing GovTribe's Contract and Grant Tools for Claude

GovTribe, a Claude marketplace integration for searching government procurement and spending data, lets users look up government contracts, awards and vendors from within Claude. Thirteen of its tools fall into three families with parallel names: federal contracts, federal grants, and state and local contracts.

| Record type in the name | Federal contracts | Federal grants | State and local contracts |
|---|---|---|---|
| Opportunities | `Search_Federal_Contract_Opportunities` | `Search_Federal_Grant_Opportunities` | `Search_State_And_Local_Contract_Opportunities` |
| Awards | `Search_Federal_Contract_Awards` | `Search_Federal_Grant_Awards` | `Search_State_And_Local_Contract_Awards` |
| Sub-awards | `Search_Federal_Contract_Sub_Awards` | `Search_Federal_Grant_Sub_Awards` | none listed |
| IDVs | `Search_Federal_Contract_IDVs` | none listed | `Search_State_And_Local_Contract_IDVs` |
| Vehicles | `Search_Federal_Contract_Vehicles` | none listed | `Search_State_And_Local_Contract_Vehicles` |
| Programs | none listed | `Search_Federal_Grant_Programs` | none listed |

The federal contract family is the largest, with five tools. The federal grant family and the state and local family each have four.

Opportunities and awards are the only record types that appear in all three families. Sub-award tools exist for federal contracts and federal grants, while GovTribe's listing shows no sub-award tool for state and local contracts. IDV tools and vehicle tools appear in both contract families but not among the grant tools. Among these three families, only federal grants has a tool with "Programs" in its name. The state and local family therefore matches the federal contract family on four of five record types, and the missing one is sub-awards.